**An empty history after a hosting change**

When chat history and uploaded skills seem to vanish right after the add-in's host, port, or scheme changed, the data has not been destroyed. It remains in the old store, unread. Browsers hand out storage by scheme, host, and port, so a switch of host or port, or from `https` to `http`, starts Claude for M365 on a fresh store with nothing in it.